# MCP Apps in Claude Desktop on 3P: two ways of hosting a widget

Most connector tools answer with text. Some return an MCP App, an interactive widget that Claude Desktop renders where the plain-text tool result would otherwise appear.

In the general case, each widget loads in a sandboxed iframe on `*.claudemcpcontent.com`. Two conditions let it appear: `disableNonessentialServices` is unset or `false`, and the organization's perimeter firewall allows the widget hosts given in Anthropic's firewall rules. When the key is `true`, `*.claudemcpcontent.com` is blocked and the conversation displays an error in the widget's place.

The second case requires Claude Desktop 19.9903.0 or later and applies to Code sessions on the device or in WSL. There, an MCP server that Claude Code connects itself can return an MCP App too, and Claude Desktop shows it in a frame served by the app, not on `*.claudemcpcontent.com`. With `disableNonessentialServices` set to `true`, the conversation falls back to the plain tool result. These widgets are not shown in Code sessions on an SSH host, nor in a HIPAA-ready organization managed from the Enterprise Admin Console.

From Claude Desktop 20.3155.0, a widget of this second kind can call its own server's tools, even without a click from the user; before that version it cannot call tools. Every call passes through Claude Code's permission rules, the session's permission mode, and the organization's hooks, and a call allowed by a rule or by the mode runs with no prompt. An administrator restricts a tool by adding a deny or ask permission rule to Claude Code's managed settings. Where the device or WSL distribution has no managed settings yet, "Add a key to Claude Code managed settings" should be read first, because new settings can otherwise replace the policy Claude Desktop supplies to Claude Code, or end WSL sessions.